**Q: For a tool on `anthropic_beta_bedrock_agent`, `permission_policy` is a plain string with just allow or ask as choices, isn't it?**

It isn't a string, and there are three choices. In the Anthropic Terraform provider (public beta), `permission_policy` controls whether a tool's calls are auto-approved or require confirmation. For an `agent_toolset_20260401` tool such as `bash`, `edit` or `glob` on this Amazon Bedrock agent resource, it is a set of attributes with three optional blocks: `always_allow`, `always_ask` and `auto`. For `bash` and `edit`, the schema lists no nested fields inside those blocks, so you write the block as an empty object:

```terraform
tools = [{
  agent_toolset_20260401 = {
    configs = [{ edit = { permission_policy = { auto = {} } } }]
  }
}]
```